Marcus, a consultant, wants the instruction bundle he delivers to clients to record who wrote it, which release it is and how it is licensed. His first attempt put `author` and `version` flush left beside everything else, and he isn't sure that is the right layout.

In an Agent Skills `SKILL.md` file, such extras are indented under the optional `metadata` field, while `license` is its own optional top-level field:

```markdown
---
name: pdf-processing
description: Extract PDF text, fill forms, merge files. Use when handling PDFs.
license: Apache-2.0
metadata:
  author: example-org
  version: "1.0"
---
```

Here `author` and `version` are nested keys inside `metadata`. The version appears in quotes as `"1.0"`, consistent with `metadata` being a map from string keys to string values. Marcus copies this layout and substitutes his own firm and release number.